A warehouse operations chatbot on the Claude API varies how much effort the model spends from one message to the next. The team tuned that setting on their current model and now wants to replay the same bundle of speed changes on other candidate models, with the values hard-coded in the test runner.

Hard-coding is the mistake to avoid. In a measured latency search, a **configuration** is one choice of model, effort and thinking, and it uses the effort levels that its model accepts. A **combination** is a set of other changes switched on together. When a combination runs across several configurations, per-message effort is reset to each configuration's own accepted levels.

The team should look up the effort levels that each candidate model accepts, set the per-message values from that list, and then run the combination and add it to the shared results table.